**Questions and answers on AI code migrations at Anthropic**

The answers below report Anthropic's positions in its July 16, 2026 article on running large-scale code migrations with Claude Code.

*How much migration work had Anthropic done this way?*
In the month leading up to the article, individual Anthropic developers migrated 10 code packages consisting of tens to hundreds of thousands of lines of code. Their tools were Claude Fable 5, Claude Opus 4.8, and dynamic workflows.

*Why does Anthropic consider migrations a good fit for these models?*
It points to several properties of the task. Work spreads across thousands of independent units such as files and crates, so agents need not wait on one another. The old code serves as a spec. Many large codebases come with a test suite that referees the work objectively. And whenever a compiler or test run fails, that failure is the next thing an agent fixes.

*Can a team simply reuse its current tests?*
Often it cannot. Tests in the original language frequently depend on internal functions that the target code won't have. Anthropic therefore makes a strong judge a prerequisite: a check able to evaluate the original and the target code on equal terms. Lacking one, the project has neither an exit condition nor a measure of success.

*Is it still risky for the engineer who proposes the project?*
Anthropic argues that the career risk has shrunk. In the past, a team could maintain two parallel codebases for quarters or years, and a result of 90% parity meant a bigger headache than the one it started with. Today, Anthropic says, the worst-case scenario is that you delete the branch and try again.